**Worked example: five requests and how rfq-to-quote answers them**

Suppose an estimator is running rfq-to-quote, a skill in the Claude for Manufacturing plugin, on a two-line inquiry. Line 1 adapts a prior part's Fusion model (path B of step 7, the design step). Line 2 has text specs and no drawing (path A).

**"Update the old part's model directly."** The skill has Claude decline in one line, because the adapted model is always a new document. Had the prior model been unavailable, line 1 would have fallen back to path C2, built from the drawing in a new document with the reason given.

**"Send line 2 as a firm quote."** This is declined too. Path A dimensions are all labelled `from_text`, and the result is a ROM (rough order of magnitude) that appears as budgetary on the customer document, with no account of how it was estimated. Firm pricing needs a drawing, whose arrival re-runs step 7.

**"Pass the model's cheaper method on to the customer."** The idea belongs in `cost_down_proposals` on the internal sheet and is never sent to the customer.

**"Just save the quote to a file."** A Word or Excel copy is acceptable, and `.txt` is not, but the full document is still printed in the reply. A document only on disk has been neither seen nor checked. By related rules, a record handed to another skill is saved and summarised, not pasted as raw YAML, and the approver's name is asked for, not read from the account.

**"They countered on price, so rerun the model."** Nothing about the part changed, so step 7 stays closed and CAD is never reopened. `quote-build` re-derives from the stored operation record, and the estimator releases the revision at Gate 4 as with any quote.